The cold-start-interview skill of the commercial-legal plugin (anthropics/claude-for-legal) gives Claude a notice for non-lawyer users, to be said once and not on every output. It says they can use every feature: research, review, drafting and tracking. Two things change. Outputs are framed as research for attorney review rather than verdicts like "GREEN — sign it." The plugin also pauses before steps with legal consequences, namely signing a contract, sending redlines to a counterparty, and accepting or declining a renewal, to ask whether an attorney has reviewed and to prepare a short brief for that conversation.